`/link-review`, `/model-check` and `/notebook-review` are the three slash commands included in the Claude Cookbooks repository. They work both in Claude Code, for local development, and in GitHub Actions CI. `/link-review` validates links in markdown and notebooks, `/model-check` verifies that Claude model usage is current, and `/notebook-review` performs a comprehensive notebook quality check. In Claude Code they are invoked like this:

```bash
/notebook-review skills/my-notebook.ipynb
/model-check
/link-review README.md
```